**Low rep counts and the train-down, test-up pattern**

A rep is one repeated run of an eval case, and low rep counts make scores noisy. For that reason, `/claude-api hillclimb` treats a round where the train score dropped and the test score rose as noise when reps are few. The change to the Claude-powered app is kept only if a second run shows the same pattern. Train here means the cases the analyzer reads, and test means the split used for the final result. A separate rule settles ties: prefer the later round.